**Marketplace validation is a `POST`, so surely a `read:plugins` key gets refused. Do I need write access just to check a Git repo before connecting it?**

You don't. In the Plugins API for Claude Enterprise organizations, `read:plugins` grants marketplace validation, even though those endpoints are `POST /v1/organizations/plugin_marketplaces/validate_repository` and `POST /v1/organizations/plugin_marketplaces/validate_archive`. A marketplace is a container of plugins, and validation checks its content before you connect it.

The same scope covers every `GET` endpoint in the Plugins API: plugins, versions, installation settings, shares and marketplaces. Archive downloads are included, meaning a version's files at `GET /v1/organizations/plugins/{plugin_id}/versions/{version}/content`. An Enterprise Admin API key with only `read:plugins` can therefore list plugins, download their files and validate a marketplace.